Finding the identifier of a Claude Platform organization's default workspace can start from either of two places. One is an API response, which carries it in the `anthropic-workspace-id` response header. The other is a Developer API key scoped to the default workspace, whose `scope` field holds it. The value has the prefix that all workspace IDs share, `wrkspc_`; an example of the format is `wrkspc_01JwQvzr7rXLA5AGx3HKfFUJ`.